Filtering a response's content before resending it can drop blocks that the Claude API requires. In a tool-use loop with thinking on, for example with Claude Sonnet 5.6, the request that delivers the tool result must include the last assistant message's `thinking` blocks as they came. The safe approach is to edit nothing and resend the whole array. This step is called preserving thinking blocks, and with the Anthropic Python SDK it looks like this:

```python
# messages: history so far; response: the reply holding the tool call;
# tool_results: the list of tool_result dictionaries
messages.append({"role": "assistant", "content": response.content})
messages.append({"role": "user", "content": tool_results})
```